**Testing an MCP tool description against likely requests**

An MCP tool description can be checked by trying it against things people are likely to ask Claude, then adding a sentence wherever Claude would have to guess. Take `find_available_rooms`, a room-booking tool. The request "Book me a room for six people" shows that Claude might call `book_room` first, without the room ID that only `find_available_rooms` provides. The sentence to add is: "Use this tool to get a valid room ID before calling book_room."